`org:admin` is the OAuth scope that gives a Workload Identity Federation token full access to Anthropic's Admin API, such as organization members, invites, workspaces, and API keys, apart from a few requests. Limits apply to federation resources. An `org:admin` access token can create or modify only rules scoped to `workspace:developer` or `workspace:inference`, and it cannot update an issuer that backs a rule with any other scope.